Amara, a data engineer, just renewed her expired company login for her coding assistant. To her surprise, her separate sign-in to the company gateway is gone too.

This is expected when Claude Code is managed from the Enterprise Admin Console. When the organization sign-in ends, Claude Code also removes the developer's sign-in to the organization's gateway or Amazon Bedrock proxy, or their in-app Google, Workforce Identity, or Entra ID sign-in. Renewing therefore takes a second step. Inside Claude Code, Amara runs:

```text
/login
```

Her teammate uses Claude Code in VS Code, where the step can differ. If that second sign-in goes through the organization's identity provider, Google, or Microsoft Entra ID, VS Code users run this in a terminal instead:

```bash
claude auth login --organization-gateway
```